**In the Claude Cookbook notebook for synthetic test data, is `planning_text` the bare plan or does it include the XML tags? The regex group looks like it captures only the inside.**

The stored value includes the tags. You're right that the capture group holds only the inner text, but the Python notebook "Generate synthetic test data for your prompt template" strips surrounding whitespace and wraps the plan again before saving it:

```python
planning_match = re.search(r"<planning>(.*?)</planning>", result, re.DOTALL)
if planning_match and not planning_text:
    planning_text = "<planning>\n" + planning_match.group(1).strip() + "\n</planning>"
```

So `planning_text`, Claude's plan for generating variable values, begins with `<planning>` and ends with `</planning>`, each on its own line. That wrapped string is what `print(planning_text)` shows and what later calls pass to the notebook's `get_test_data` helper.